# A pile of custom tool definitions around Playwright

A pest-control company schedules visits through property managers' websites. Its developer already has a Playwright wrapper, none of the provider drivers fits, and she is about to invent her own tool definitions for "open page" and "click".

Anthropic's Python and TypeScript SDKs supply a base class for this, in beta: `BetaAbstractBrowserToolset20260801`. Extending it produces a driver for Claude's browser use tool. The SDK runs the checks you configure, sends each passing call to a method (a member) of the class, and builds the `tool_result`. The subclass holds a `backend`, your own wrapper, and forwards the toolset options:

```python
class MyBrowser(BetaAbstractBrowserToolset20260801):
    def __init__(self, backend, **options):
        super().__init__(**options)
        self.backend = backend

    def left_click(self, context, input) -> None:
        self.backend.click(input.target, input.tab_id)
```

Other members follow suit: `navigate` calls the backend's `goto`, and `screenshot` calls its PNG capture. Every driver also needs a state report, `_browser_state` in Python.